Linked cloud accounts are added one account at a time as Claude usage spreads. Each is an AWS account, Google Cloud project, or Azure subscription that your organization has proved it administers. When you start to use Claude in another one that needs the same Anthropic programs, link it as well. Be selective, though: programs that your organization is already approved for can apply once an account is linked, so leave unlinked any account that shouldn't have them.